A config file at a comic-book lettering startup lets each project name its Claude model as a free-text string. The developer is adding a "continue where it paused" option for long scripts and wants to show it only when the chosen model can do that.

The option maps to Resumable Messages, a beta feature (beta header `resumption-2026-10-08`) that fourteen models support. An allowlist in Python handles the check:

```python
RESUMABLE_MODELS = {
    "claude-opus-4-8",
    "claude-haiku-5-5",
    "claude-sonnet-5", "claude-sonnet-5-5", "claude-sonnet-5-6",
    "claude-opus-5", "claude-opus-5-5", "claude-opus-5-6",
    "claude-fable-5", "claude-fable-5-1", "claude-fable-5-2",
    "claude-mythos-5", "claude-mythos-5-1", "claude-mythos-5-2",
}

def can_resume(model: str) -> bool:
    return model in RESUMABLE_MODELS
```

Matching exact IDs matters more than matching a family name. The list has one Haiku model, `claude-haiku-5-5`, and four Opus models, of which `claude-opus-4-8` is the only one with a version 4 number. Sonnet, Fable and Mythos each contribute three. A project set to any ID outside the list shouldn't see the option.